Stored batch jobs, stored files and persistent code execution containers are the kind of state that Claude API features such as the Batch API, the Files API and the code execution tool depend on. Data sent to these features follows the retention policy documented for each one. Requests to them are not blocked unless Anthropic's feature eligibility table states an exception, and only that specific data leaves the arrangement. This is what a "No" rating means under legacy zero data retention (Legacy ZDR).